`np.linalg.norm(v, axis=1, keepdims=True)` supplies the per-row Euclidean norms needed to renormalize truncated Voyage AI Matryoshka embeddings, vectors that hold coarse-to-fine representations and can be shortened. The Python pattern below slices default 1024-dimensional `voyage-code-4` vectors to 256 dimensions, raises a `ValueError` on any zero norm to prevent division by zero, and divides.

```python
import numpy as np
import voyageai

vo = voyageai.Client()
embd = vo.embed(["Sample text 1", "Sample text 2"], model="voyage-code-4").embeddings

v = np.array(embd)[:, :256]
row_norms = np.linalg.norm(v, axis=1, keepdims=True)
if np.any(row_norms == 0):
    raise ValueError("Cannot normalize rows with a norm of zero.")
resized_embd = (v / row_norms).tolist()
```